No agent in the Claude Managed Agents beta can exist without a model and a human-readable name, so an update can't clear `model` or `name`; it can only replace them. The system prompt and the description can be replaced too, and they can also be removed. Removal uses a null value on `system` or `description`: `null` in JSON, `None` in Python, `nil` in Ruby (where the system prompt field is `system_`), and `Optional.empty()` in Java. In Python, the system prompt is dropped like this:

```python
client.beta.agents.update(agent.id, system=None)
```